**Covering every route of an MCP tunnel with one name**

A proxy serving several routes in a Claude Platform MCP tunnel (research preview) needs a server certificate whose names match each of them. For a route called `wiki`, the matching DNS name is `wiki.<tunnel-domain>`, built on the tunnel's base domain. One wildcard, `*.<tunnel-domain>`, handles every route at once, and the setup component's generated certificate uses a wildcard too. These names belong in the certificate's Subject Alternative Name.